The one-person IT team at a veterinary clinic chain is adding a scheduling vendor's server to Claude Desktop. He doesn't know which permissions to request at sign-in and is about to guess at a list.

He may not need one. On a managed MCP server set to **Bring your own client**, the **Scope** field holds the scopes, or named permissions, for the authorize request, separated by spaces. When the field is empty, Claude Desktop requests the scopes that the server advertises.

**Scope** is required in these cases:

- **Tenant ID** is set.
- **Omit resource parameter** is on.
- **Auto-connect** or **Auto-connect with your identity provider** is on.

His entry uses none of those, so **Scope** is optional and he leaves it empty. If he later turns on either **Auto-connect** switch, he has to fill it in.